**What `ant apply` creates for the road trip planner**

`ant apply`, as run by the setup script of Anthropic's road trip planner quickstart, creates four Claude Managed Agents resources and writes their IDs to the lockfile `claude-lock.json`:

- an environment whose networking is limited to `developer.nps.gov` and `api.windy.com`;
- a vault;
- a reviewer agent on Opus with a review-only prompt;
- a planner agent with bash on, `web_search` and `web_fetch` off, and a `multiagent` coordinator roster that names the reviewer's file.